# Troubleshooting: a Claude benchmark skill describes an input instead of containing it

**Context.** In the Claude Academy course "AI Fluency for Scientists (beta)", you build a five-item personal benchmark and ask Claude to save it as a skill that runs when you type "run my benchmark." Each item pairs an input, the material that Claude works on, with criteria for a passing answer.

**Symptom.** When you read the saved skill, one item says something like "a paragraph from the user's draft", and the paragraph itself is absent.

**Why it matters.** Results from two runs are comparable only when each input is exactly the same both times. A description fixes no exact text. The skill is also supposed to run without asking you anything, which requires the material to be inside it.

**Fix.**

1. Read through the skill and confirm, item by item, that all five inputs appear written out in full.
2. For any input that is only described, ask Claude to write it out.
3. Ask Claude to save the skill again.

**Prevention.** State the requirement when you first ask Claude to save the benchmark, and ask to see the result. The course's prompt ends with these two sentences:

```text
Put the five inputs and the passing criteria inside the skill, word for word, so that it runs without asking me anything. Then show me the skill.
```

The request covers the passing criteria as well as the inputs. Its final sentence puts the skill in front of you so that you can check it.